`cache_read_input_tokens` is where credited tokens land once a fallback credit is redeemed. Fallback credit is a Claude Messages API beta that bills a retry on another model at the cache read price for the part the refused request read from its cache. Those tokens leave `cache_creation_input_tokens`, as in this example of a retry's usage:

```json
{
  "usage": {
    "input_tokens": 32,
    "cache_creation_input_tokens": 0,
    "cache_read_input_tokens": 100000,
    "output_tokens": 264,
    "fallback_credit": { "status": { "type": "redeemed" } }
  }
}
```